Two clusters at a parcel-locker company already share one self-made signing pair for their connection to Claude Enterprise. A developer adding a Docker Compose install of the same tunnel wonders whether to generate fresh files.

Under the MCP tunnel's "Your own CA" option, where you supply the certificate authority (CA) that the setup component reads, reuse an existing CA when all of these hold:

- You created it for this option.
- It's active on the tunnel.
- Setup hasn't refused it.

A CA shared by several clusters is one such case. Take its `ca.crt` and `ca.key`, and skip both creating a CA and adding one to the tunnel. Point setup at it with `--ca-dir=/data/own-ca` in place of `--register-ca`, copy the files into `data/own-ca`, and run setup. Afterward, delete your working copy of `ca.key`. The copy in `data/own-ca` stays, since setup reads it.